The director of a small language school is about to connect Claude to the freee products her office uses. She assumes that anything appearing in the Claude marketplace has tools that Anthropic has confirmed will work and stay the same, and she asks her assistant whether that is right.

It is not what the freee plugin's listing says. The page carries this warning: "Only use plugins from developers you trust. Anthropic does not control which tools developers make available and cannot verify that they will work as intended or that they won’t change."

The warning gives its reasons. Developers decide which tools a plugin offers, and Anthropic can verify neither that those tools behave as intended nor that they will stay as they are. The director's step, before selecting "Add to Claude" for the freee plugin, is to decide whether she trusts its developer.